# Troubleshooting: a Claude Enterprise member's usage has paused in a pooled group

**Symptom.** A member of a group that has a pooled budget, meaning one monthly amount shared by the whole group, can no longer use Claude.

**Cause 1: the member's own limit is spent.** Requests count against the member's monthly limit as well as the group's pool, so a member can be stopped while the pool still has money. This is more likely when the per-member limit was set as an equal share of the pool. It is meant to be a guardrail.

**Cause 2: every pool the member can use is empty.** An exhausted pool pauses usage for group members who have no other pooled budget left. The pause lasts until an admin raises the pool or it resets the next month. Billing admins are emailed when the pool reaches 50%, 75%, 95% and 100%, so look for those alerts.

**Why are some teammates still working?** They may belong to a second pooled group with budget remaining. For a member of several pooled groups, the largest pool is drawn on first unless an admin has set a custom order under Pooled budget priority.

**Why is spend a little above the limit?** Usage can go slightly over a limit before the pause takes effect.

**Prevention.** Review Time at limit on the Usage page each month to see how often members reach their limits. Power users such as engineers, data scientists and researchers can be given higher or uncapped individual limits, provided they use the right Claude model for each task. In the same review, note anyone consuming very little, since that person may not be activated yet.